**Q: In the customer-support plugin's /kb-article skill, "archived" and "retired" are different states, aren't they? I think an archived article is still kept somewhere.**

That's right. The `/kb-article` skill in Anthropic's customer-support plugin defines a five-stage lifecycle for knowledge base articles, and those two are the last stages:

1. **Draft**: the article is written and needs review.
2. **Published**: it is live and available to customers.
3. **Needs update**: it is flagged for revision because of a product change, feedback or age.
4. **Archived**: it is no longer relevant but is preserved for reference.
5. **Retired**: it is removed from the knowledge base.

An archived article is therefore preserved, while a retired one is removed.